For a birdwatching digest, one developer wrote regular expressions to trim web pages about recent sightings, because whole pages were flooding Claude's prompt and raising the bill.

The Claude API's web search and web fetch tools can do that trimming. On February 17, 2026 both gained dynamic filtering, which uses code execution to filter results before they reach the context window. The stated benefits were better performance and reduced token cost.

The developer might worry that running sandboxed code adds a charge. On the same date, code execution on the Claude API became free when used with web search or web fetch. The condition matters: code execution used standalone, without either web tool, has its own pricing. If the digest later runs code with no search or fetch involved, that usage falls under the standalone pricing.